A drone-mapping startup keeps survey imagery behind a token-protected service. Its developer saved the token for Claude without any error, but whenever Claude pulls a page from that service with its fetch tool, the request arrives with no authentication.

The token was stored as a credential, a secret that Claude Tag attaches to Claude's matching requests, through the Claude Tag API (beta, Claude Enterprise organizations only). A successful save proves little here. The API accepts a host in `allowed_hosts` even when the credential will never apply to it, because credentials don't apply to requests that domain entries don't cover.

The startup runs Claude in an environment that Anthropic hosts. There, the uncovered requests include those from Claude's fetch tool and those sent to GitHub. Listing the host in the credential doesn't put the token on either kind of request.